**Q: What gives my OAuth app permission to actually charge customers' Claude orgs? Is there a scope?**

There is: `billing:attribution`. It lets an OAuth app bill your customers with Linked billing, the Claude API beta where customers pay for Claude usage in your product through their own organization.

You get the scope while creating the app in the Claude Console. Look under **What the app can do** and confirm that **Bill and link to organizations** is selected. You must also agree to the Linked Billing Beta Terms for your organization: select the checkbox that reads **I accept Linked Billing Terms on behalf of** your organization, then click **Continue**.